Does the older Microsoft token format mean fetching signing keys some other way? A developer on a meeting-notes action-item extractor on Azure Kubernetes Service (AKS) asks this after learning that her tokens are v1.0, and she starts sketching a script to copy keys by hand for the Claude connection.

No script is needed. In Workload Identity Federation, the federation issuer has a `jwks` setting for the JSON Web Key Set (JWKS), the keys used to verify token signatures. The v1.0 issuer URL, `https://sts.windows.net/<TENANT_ID>/`, and the v2.0 URL, `https://login.microsoftonline.com/<TENANT_ID>/v2.0`, share the same JWKS. Discovery mode therefore works for either version of Microsoft Entra token.

```json
{
  "name": "azure-prod-tenant",
  "issuer_url": "https://sts.windows.net/<TENANT_ID>/",
  "jwks": { "type": "discovery" },
  "max_jwt_lifetime_seconds": 7500
}
```

Shared keys do not make the URLs interchangeable: `issuer_url` must still match the token's `iss` claim exactly.